The EFS setup guide includes steps titled "Check your setup", and these are the verification step for an internal organization using Enterprise Frontier Safeguards (EFS), a beta offering. An internal organization is the separate organization in which a company that serves Claude to its own customers keeps its staff's use of Claude. Verification comes last: first create or link that organization, wait for any copy of Legacy zero data retention (Legacy ZDR) to turn on, and set up EFS in a new workspace. After that, run through "Check your setup".